# How to Write a Deck Check Report with the ib-check-deck Template

The ib-check-deck skill, in the Pitch Agent plugin of Anthropic's anthropics/financial-services repository, supplies a template for reporting problems in a presentation. These steps follow its order.

1. **Title the report.** Use "Deck Check Report: [Presentation Name]" with the deck's name filled in.

2. **Lay out the five sections.** They run Summary, Critical Issues, Important Issues, Minor Issues and Final Checklist.

3. **Write the Critical Issues in two subsections.** Under Number Consistency, name the issue and the slides, record the value that each slide shows and recommend an action. Under Data-Narrative Alignment, quote the claim, say what contradiction the data shows and recommend an action:

```markdown
### Data-Narrative Alignment
1. **[Issue name]** (Slides X, Y)
   - Claim: "[quoted text]"
   - Data shows: [contradiction]
   - Action: [recommendation]
```

4. **Identify the Important problems.** The skill's classification puts four kinds at this level, meaning they should be fixed: casual or informal language, vague claims without specificity, terminology inconsistency and missing chart sources.

5. **Record the Minor issues**, then close with the Final Checklist and its five boxes:

```markdown
## Final Checklist
- [ ] Numbers reconciled
- [ ] Narrative matches data
- [ ] Language meets IB standards
- [ ] Charts sourced
- [ ] Formatting consistent
```

The first two boxes correspond to the two Critical subsections. "Charts sourced" corresponds to missing chart sources, one of the Important problems from step 4, and "IB" in the language box stands for investment banking.